**Q: We run Claude for M365 through Amazon Bedrock. The traces show prompts but no email address. How do I tell who did what?**

A direct-provider deployment, meaning one that authenticates against Amazon Bedrock, Google Cloud Vertex AI, Microsoft Foundry, or an LLM gateway, sends the core OpenTelemetry audit trail to your collector: prompts, tool inputs and outputs, and document URLs. It carries no Claude user identity unless members sign in through the Enterprise Admin Console.

One way to attribute those spans is a per-user attribute in the `otlp_resource_attributes` configuration key, such as `enduser.id=alice@example.com`. Deliver it from a bootstrap endpoint or, with your own Entra app registration, an ID token claim. The add-in adds it to the resource of every span and log record sent to your collector.